Ten people in finance were supposed to trial Claude's merged chat-and-tasks experience. By lunchtime, Keiko, the Primary Owner, hears from dozens of colleagues in other departments who have it too.

The cause lies in how a role-based pilot of the new unified Claude experience works on Enterprise plans. Turning on Chat and Cowork unified for the organization opens a list of eligible custom roles, all preselected, and the admin should clear every role other than the pilot role wherever that is possible.

Some entries can't be cleared. Built-in roles stay in, and so do roles set to "All capabilities" or "All generally available." Anyone holding one of those gets the experience together with the pilot group unless they are moved beforehand. For a pilot limited to finance, Keiko needed to move those members first to a custom role with Chat and Cowork unified turned off.